# Test plan for a compaction budget helper

**What is under test.** A Python helper for an agent on `claude-opus-5-6` that makes many tool calls. Such tasks can consume a large and growing number of tokens, so the agent counts compactions, estimates its cumulative usage, and ends the task gracefully at a total budget. It relies on threshold compaction in the Claude Messages API (beta `compact-2026-01-12`), which summarizes the conversation at a set input-token count.

```python
TRIGGER_THRESHOLD = 100_000
TOTAL_TOKEN_BUDGET = 3_000_000

EDIT = {
    "type": "compact_20260112",
    "trigger": {"type": "input_tokens", "value": TRIGGER_THRESHOLD},
    "pause_after_compaction": True,
}  # sent as context_management={"edits": [EDIT]}

def on_response(response, messages, n_compactions):
    if response.stop_reason == "compaction":
        n_compactions += 1
        messages.append({"role": "assistant", "content": response.content})
        if n_compactions * TRIGGER_THRESHOLD >= TOTAL_TOKEN_BUDGET:
            messages.append({
                "role": "user",
                "content": "Please wrap up your current work and summarize the final state.",
            })
    return n_compactions
```

**Cases.**

1. The stop reason is something other than `compaction`. The counter is unchanged.
2. A pause arrives with the counter at 4. It becomes 5, the estimate is 500,000, and only the assistant message is appended.
3. A pause arrives with the counter at 29. The product equals 3,000,000, and `>=` makes equality count as reaching the budget.
4. In case 3, the order is checked: the paused content comes first as an assistant message, and the wrap-up user message comes last.
5. `EDIT` holds both `trigger` and `pause_after_compaction` in a single edit.

**Out of scope.** No test should compare the product with real token usage, since compactions times threshold is an estimate, not an exact count.

**Known gap.** When safeguards block a summary, the API pauses with the stop reason `refusal`, which this helper does not count. Looking for the `compaction` block catches every pause.